**Is there a dry run for memory deletions?**

*I'm nervous about letting my self-hosted Managed Agents workers remove memories from the store. Could I preview the deletions first?*

Use the `"log_only"` mode. In Claude Managed Agents (beta), `EnvironmentWorker` has an option that decides whether files the agent deletes in the sandbox are deleted from the memory store too. In Python, pass this argument when constructing the worker:

```python
memory_sync_deletions="log_only"
```

The Go value is `environments.MemorySyncDeletionsLogOnly`. In this mode the worker performs the same checks as the default `"enabled"` mode, then merely logs what it would have removed. You can observe your workers' choices this way before you trust `"enabled"`.